**Lab notebook: first session with an MCP tunnel on a Mac**

*Goal.* Prepare a laptop for the MCP tunnels quickstart on Claude Platform. The feature, which links Claude to a private MCP server, is in research preview.

*Entry 1, machine check.* The requirements are Docker, Docker Compose, outbound internet access and OpenSSL at version 1.1.1 or newer. OpenSSL comes preinstalled on macOS and on most Linux distributions, so I had nothing to install there. A note for colleagues on Windows: OpenSSL is a separate install for them, and the `openssl` binary has to be on the `PATH`.

*Entry 2, permissions.* I confirmed that my Claude Console role is one that can manage MCP tunnels, which the setup requires.

*Entry 3, creating the tunnel.* A tunnel belongs to a single workspace. On the MCP tunnels page I first chose the workspace with the picker in the sidebar, then clicked **New tunnel** and typed a name. **Set up programmatic access** stayed off.

*Entry 4, collecting values.* Opening the new tunnel shows a **Connection** section with two things to copy. The **Domain** follows the pattern `abcd1234.tunnel.anthropic.com`. The **Token** requires a click on the eye icon before copying.

*Entry 5, working directory.* All remaining work happens inside `mcp-tunnel`, which has `config` and `data` folders. The two copied values become shell variables:

```bash
mkdir -p mcp-tunnel/{config,data}
cd mcp-tunnel
export TUNNEL_DOMAIN=YOUR_TUNNEL_DOMAIN_HERE
export TUNNEL_TOKEN='eyJ...'
```

In Windows PowerShell the same variables are assigned as `$env:TUNNEL_DOMAIN` and `$env:TUNNEL_TOKEN`.